**Matching added Anthropic connections to optional features**

Three needs in Claude Desktop on third-party (3P) each bring an extra connection to Anthropic through an optional feature. Using the Claude API without a static key or credential helper relies on Sign in with Claude Console. Fetching a claude.ai export in the import wizard, a connection limited to the time the user signs in and retrieves it, belongs to Import from claude.ai. A site safety check that contacts Anthropic comes from the built-in browser. Each connection is added by turning its feature on.